The data processor for Claude requests served on Azure is Anthropic, and the same company operates the inference, the running of the model on each request. Anthropic's changelog states both points in one sentence: "Anthropic operates the inference and is the data processor." This applies to the Azure-hosted offering of Claude in Microsoft Foundry.